Only a separate internal comparison view, which the engineering team consults during review, gets the house artifact style. The decision memo does not, since it is a controlled document that keeps to the plant's trade study template without restyling. If the plant has no template on file, the memo appears in a plain neutral format along with a note that the template is missing. These rules come from the `trade-study-report` skill in the Claude for Manufacturing plugin.